Each morning, a hotel chain's revenue team wants to see the last thing Claude said in yesterday's Claude for Microsoft 365 sessions in Excel. The developer's script downloads every message and keeps only the final few.

The Compliance API, offered to Claude Enterprise organizations, sorts a local session's messages oldest first unless told otherwise. Adding `order=desc` flips the order so the newest messages lead:

```bash
curl --fail-with-body -sS \
  "https://api.anthropic.com/v1/compliance/apps/sessions/local/clls_01HxKpLmNoPqRsTuVwXyZaBc/messages?order=desc" \
  -H "x-api-key: $ANTHROPIC_COMPLIANCE_ACCESS_KEY" \
  -H "anthropic-version: 2026-10-21"
```

Pagination cursors (`next_page` values passed as `page`) are tied to the sort order that produced them. A cursor from an oldest-first walk returns 400 as invalid when combined with `order=desc`, so begin a newest-first walk with no `page`. If a very large session returns a 400 saying the page is too large to read, read it oldest first instead.